`pending.done()` at the top of each turn is how a Python background compaction loop (beta, Claude API) meets its timing rule. The swapped history must go out on the first request after the summary block arrives, so that thinking produced while the summary was being written stays valid. Here `pending` is the `Future` for the compaction request, and `swap_in` replaces the first `sent` messages with the summary. The check runs before the user message is appended and the turn's request is sent.

```python
if pending is not None and pending.done():
    swap_in(history, pending.result(), sent)
    pending = None

history.append({"role": "user", "content": question})
```